A strategy manager at a regional logistics firm spends most of her day working in Claude. Her director has asked for a view on a market she barely knows, and she wants to hear from people who have worked in it without opening yet another application.

She can look at GLG, a plugin listed in the Claude marketplace at claude.com/marketplace/plugins/glg. Its tagline is "Expert intelligence, instantly in your workflow". According to its listing, GLG gives instant access to the world's largest expert network directly in Claude. The description of the network as the world's largest is the listing's own claim. The plugin fits her situation because the access happens inside Claude, where she already works. To get started, she opens the marketplace page and selects "Add to Claude", which opens in a new tab.